The Claude Code GitHub Action (anthropics/claude-code-action) does not create pull requests by default. Claude pushes its commits to a branch and then provides a link to a PR submission page that is already filled in. The action's FAQ gives two reasons for this design: the repository's branch protection rules are still adhered to, and the user has final control over whether the pull request gets created.